**There's just one host I never want Claude to fetch; everything else is fine. Must I list every permitted site?**

No. Name the host in `blocked_domains` on Claude's web fetch tool, and it will never fetch from there:

```json
{
  "type": "web_fetch_20250910",
  "name": "web_fetch",
  "blocked_domains": ["private.example.com"]
}
```

The opposite approach is `allowed_domains`, which restricts fetching to the domains you list. Pick one of the two, because they can't be combined. A URL stopped by domain filtering comes back as an error result with the code `url_not_allowed`. An organization admin can also set allowed or blocked domains for web fetch on the Capabilities page of the Claude Console.